Claude Opus 5.6 is the only other model that retains reasoning from Claude Fable 5.2 and Claude Mythos 5.2 when a conversation switches away from that pair. For a turn that runs on any model besides those three, the Claude API drops the reasoning, held in thinking blocks, that the two models wrote. The rule also covers retries on Claude Fable 5.2's permitted fallback targets, since a retry is a turn on another model.